**Q: It feels odd to spell out what a tool *can't* do. Should a Claude API tool description really include that?**

It should. Caveats and limitations are one of four things a complete description covers, alongside what the tool does, when it should and shouldn't be used, and what each parameter means and how it affects behavior. Stating what the tool does not return is especially useful if the name is unclear. This description for a `get_stock_price` tool says it returns the latest trade price in USD and ends by ruling out everything else:

```json
"description": "Retrieves the current stock price for a given ticker symbol. The ticker symbol must be a valid symbol for a publicly traded company on a major US stock exchange like NYSE or NASDAQ. The tool will return the latest trade price in USD. It should be used when the user asks about the current or most recent price of a specific stock. It will not provide any other information about the stock or company."
```